A note on stderr from the Claude Platform `ant` CLI can reveal that API requests are using a credential from the environment and not a saved profile. It appears even for a command like `ANTHROPIC_PROFILE=other-ws ant models list`, because an exported credential takes precedence over a profile named that way and over the active profile too. The variables with this precedence are `ANTHROPIC_API_KEY` and `ANTHROPIC_AUTH_TOKEN`.